To learn which file the agent wants linted, a developer of dental-lab order software scans its prose for phrases like "please check" and guesses the path with a regular expression. A custom tool in Claude Managed Agents (beta header `managed-agents-2026-04-01`) replaces the guessing. It is an entry with `"type": "custom"` in the `tools` array sent to `POST /v1/agents`, and `input_schema` holds a JSON Schema describing its inputs. Below, `file_path` is a required string. When the agent calls the tool and the call is allowed, the developer's code runs the linter and returns the output in a `user.custom_tool_result` event. Under the `auto` policy, a call can pause for approval.

```json
{
  "type": "custom",
  "name": "run_linter",
  "description": "Run the project linter on a file",
  "input_schema": {
    "type": "object",
    "properties": {
      "file_path": { "type": "string", "description": "Path to lint" }
    },
    "required": ["file_path"]
  },
  "permission_policy": { "type": "auto" }
}
```